Some avatar requests can't be met by editing the photo. The setting may have to move ("she's now in a kitchen, not a bedroom"), outfit, pose, setting and lighting may all change together, a portrait may have to become a full-body shot, or the user may explicitly want a "polished" or "studio" look. These are the situations that call for a fresh frame, and the QuickDesign skill in anthropics/claude-plugins-community reserves compose-style prompts for them in its avatar reference.